**Q: If I edit my playbook in the privacy-legal plugin, what happens in its other commands? Say I cut sub-processor notice from 30 days to 14.**

The `/privacy-legal:customize` skill in anthropics/claude-for-legal uses that very change as an example. Its wording for Claude's explanation is: "`/dpa-review` will now flag anything shorter than 14 days as a deviation. Existing DPAs stay as logged." So data processing agreements (DPAs) that are already logged are left as they are. A second example concerns data subject access requests (DSARs). When a new DSAR exemption is added to the playbook, `/dsar-response` will surface that exemption in the assessment step where the facts match.